Kwame, a freelance developer, has a summary for each of his client's rental contracts. He currently picks matches by counting shared keywords and would rather have a number showing how well each contract fits a question.

The `rank_documents(query, top_k=3)` method in the Claude Cookbook guide "Summarization with Claude" gets that number from Claude. This Python method scores every summary in a separate call:

```python
for summary in self.summaries:
    prompt = f"Legal document summary: {summary}\n\nLegal query: {query}\n\nRate the relevance of this legal document to the query on a scale of 0 to 10. Only output the numeric value:"
    response = client.messages.create(
        model="claude-haiku-5-5",
        max_tokens=1024,
        output_config={"effort": "low"},
        messages=[{"role": "user", "content": prompt}],
    )
```

Each request to `claude-haiku-5-5` carries one summary plus the query, sets effort to low, and asks for the numeric value only. By default, the method returns the three best-scoring documents.